Pasting speed-up instructions into the system prompt is one option, but it captured only about 8 percent in time savings when Anthropic tested Claude Opus 5.6. Delivering identical wording as a system message, triggered by a command that ran longer than 15 seconds, brought average time down by about 15 percent. Quality stayed similar and cost rose slightly. The wording in question is the slow-command reminder, which starts "One of your commands was slow" and is sent at most once per minute.